**Walkthrough: the path of a quote request through a Claude insurance chatbot**

Anthropic's customer support agent guide builds a Python chatbot that answers product questions, stays on topic and generates quotes through tool use, meaning that Claude sends a request to use a tool and receives the tool's response. Following along takes Python 3.10 or later, a Claude API key set as the `ANTHROPIC_API_KEY` environment variable, and three packages:

```bash
pip install anthropic streamlit python-dotenv
```

The planned quote sequence for car insurance runs as follows.

1. **Trigger.** The customer expresses interest in an insurance quote.
2. **Questioning.** Claude asks a set of questions to determine the appropriate quote. The questions are not fixed, since Claude adapts them to the customer's responses.
3. **Tool request.** Claude sends a request to use the quote generation API tool, together with the necessary information gathered from the customer.
4. **Presentation.** The response information comes back from the tool. Claude synthesizes it into a natural reply and presents the quote that was provided.
5. **Follow-up.** If the customer has more questions, Claude answers them as needed.
6. **Closing.** Claude guides the customer to the next steps in the insurance process and ends the conversation.

A separate task, conversation management, covers detours. Suppose the customer asks for a dinner recipe, which has nothing to do with insurance or cars. The planned behavior is for Claude to make clear that it does not discuss unrelated topics and to redirect the customer to car insurance.